The prerequisites for Claude in Microsoft Foundry are three required items and one optional tool. The required ones are an active Azure subscription, access to the Foundry portal at https://ai.azure.com/, and an Azure role-based access control (RBAC) role for the Foundry resource you create, for example Foundry User or Cognitive Services User. The Azure CLI is the optional one. It can fetch Microsoft Entra ID tokens with this command:

```bash
az account get-access-token
```